**My sense is that teams delay patches mostly because they're afraid of breaking production. Is that how Anthropic sees it, and what's the fix?**

That matches the view of Michael Moore, Anthropic's Cybersecurity Lead. In "Seven security projects for defenders to start now" (December 18, 2026), he says teams hesitate to patch because they fear an outage, and that the remedy is to make a bad patch cheap to catch and undo. He recommends investing in automated tests, canary deployments, and fast rollback. A team that can roll back or rebuild quickly can confidently let agents ship more patches. Moore also tells teams to verify each fix on the running system, writing: "A closed ticket is not evidence that the vulnerability is gone."